Does turning on streaming for the Claude Messages API help only with prose? It does not. When a response involves tool use or extended thinking, that content can arrive incrementally as well, carried by server-sent events. The increments are called deltas, and a Messages API stream can contain tool use deltas and extended thinking deltas in addition to text deltas.